Measuring the size of a prompt in tokens is a separate asynchronous call in the Claude API's C# SDK. The caller states the model, for example `claude-opus-5-6`, along with the messages, and receives a result whose `InputTokens` value fits a `long` variable. The result type is `MessageTokensCount`, the parameter type is `MessageCountTokensParams`, and the method is `CountTokens` on `client.Messages`.

```csharp
var countParams = new MessageCountTokensParams {
    Model = "claude-opus-5-6",
    Messages = [new UserMessageParam { Content = "Plan a three-day hike." }],
};
MessageTokensCount count = await client.Messages.CountTokens(countParams);
long inputTokens = count.InputTokens;
```